After scrolling through hours, totals and balances, the owner of a daycare center wants to know exactly what she is agreeing to when she says yes. A bare "OK to proceed?" would send her back up the page to find the amount.

The payroll-prep skill in Anthropic's Small Business plugin ends its run sheet, the document an owner reviews before payroll goes ahead, with an approval question. It is the last thing on the sheet, and it is stated as a total and a date. The skill's sample wording gives the number of people, the hours, the cash going out, the pay date and the open flags:

> 5 people, 230 hours, USD 10,652 out on March 20, with 2 flags still open. Stage it?

This fits the plugin's README, which says every skill pauses before taking action and nothing gets paid without the owner's say-so.